Tuning a Claude-powered crossword clue generator will take a hobbyist most of a week, an hour each evening. On the second night she opens a new session and finds that everything about yesterday's attempts lived in a closed terminal window.

An eval hill-climbing loop (run the eval, read failures, change the codebase, rerun) is expected to last multiple rounds and possibly multiple sessions. For that reason its state is kept on disk, where it survives interruption and lets her see the history of what was tried. A reasonable default working directory is `.claude/hillclimb/<flow-name>/`, which for her project could be:

```
.claude/hillclimb/crossword-clues/
```

That location is only a default, and the directory can go wherever fits her repository. Inside it, `_state.json` holds the loop state, including `current_round`, while `baseline/`, `v1/` and `v2/` hold each run's results.